Mei's team keeps its systems on AWS, but her developers think in terms of Anthropic's own API: its model IDs, its beta headers, and its token counting. She would rather not keep a cheat sheet of Amazon Bedrock equivalents.

Claude Platform on AWS fits. It serves the first-party Anthropic API on AWS infrastructure at `aws-external-anthropic.<region>.api.aws`. Three properties match what her developers expect: it uses first-party model IDs, it honors `anthropic-beta` headers as sent, and it serves `count_tokens`. As a result, none of the Bedrock-specific translation applies.

To route her team there through the Claude apps gateway, Mei adds an upstream (a destination for inference) with `provider: anthropicAws` to `gateway.yaml`, along with the required `region` and `workspace_id`. That provider needs Claude Code v2.1.198 or later.